**Sorting prompt content by how often the task needs it**

Ask of each piece of a Claude API prompt how the task uses it. Content that is unused, oversized or old can be trimmed: delete the text, lower the image resolution to what the task needs, or apply context editing. Content needed only sometimes can be deferred through tool search or skills. A large document or table needed only in part calls for efficient access, through a narrow tool or code execution. None of the three is a guaranteed gain, since an extra call or extra tokens may result; keep what the workload's eval supports.